The Safety Cases API (beta) restricts which messages can be read on Claude Platform on AWS and on Claude Models on Google Cloud (Anthropic managed). A Safety Case is a case that Anthropic sends you to investigate, and a message is readable only if one of yours lists it. Messages sent with a user profile can't be read through the API. For those, use the message's Transcript file in the workspace's Case bucket, when the workspace has one.